Zoom for Claude, the Zoom meetings connector on the Claude marketplace, includes four capability tools whose names start with `capabilities_`. They are `capabilities_discover`, `capabilities_describe`, `capabilities_invoke_read`, and `capabilities_invoke_write`. The last two share the stem `capabilities_invoke_` and end in `read` and `write` respectively. A separately named tool, `search_describe_capabilities`, also appears in the connector's tool list.